**How to Ask Claude About Threats in a Defense.com Portal**

These steps use Defense.com Threat Analysis, a plugin in the Claude marketplace that links Claude with a user's Defense.com portal so that open threats, security issues and remediation status can be viewed and queried.

1. **Add the plugin.** Its marketplace page has an "Add to Claude" link.

2. **Choose a filter.** Four are available for threats and security issues: risk level, source type, assignee and keyword.

3. **Write the request in plain language.** According to the listing, the plugin supports 200+ source type aliases, which are alternative names for a source of threats. They allow requests such as these two, both taken from the listing:

```
show me pentest findings
get m365 threats
```

4. **Know which questions the tools address.** Eight threat-query tools are listed, and their names indicate what each one concerns:
   - For priorities, the plugin has `get_biggest_risks` and `get_threat_to_remediate_first`.
   - For recent activity, it has `get_new_threats` and `get_latest_detections`.
   - For filtered lookups, it has `search_threats_by_keyword`, `get_threats_by_assignee` and `get_threats_by_source`.
   - For a closer look at a threat, it has `get_threat_details_with_context`.

Three of the four filters share a word with a lookup tool. Keyword appears in `search_threats_by_keyword`, assignee in `get_threats_by_assignee` and source in `get_threats_by_source`. Both sample requests name a source, "pentest" in the first and "m365" in the second.